Reviewing the credentials in a Claude Tag Bundle through Anthropic's beta organization API never exposes a secret, whether the caller reads all of them or just one. The full set, ordered by `created_at` with the most recent first, comes from `GET /v1/organizations/claude_tag/bundles/{bundle_id}/credentials`, named List Bundle Credentials. Appending `/{credential_id}` to that path fetches a single credential, and that call is Get Bundle Credential.